**A request names a model that the Claude API cannot find**

Suppose an application sends a model ID that is misspelled. The Claude API replies with status 404, and the Anthropic SDK converts that reply into a typed exception, a class dedicated to one status. For a C# program that class is `AnthropicNotFoundException`. A PHP or Java program receives `NotFoundException`. Programs written in Ruby, TypeScript or Python receive `NotFoundError`, which Python code references as `anthropic.NotFoundError`.